**Moving an application from hosted to self-hosted Claude Managed Agents: what carries over**

An application written for the hosted service, meaning Claude Managed Agents as Anthropic runs it, can also work with a server that you run. Both expose the same API, so the SDK and the `ant` CLI work with either one. Some features exist only on the hosted service, so compare the two before committing to the move.

**Authentication for your code changes.** On the hosted service, an application presents a Claude API key. On your own server, that job passes to the server API key, which setup generates.

**There are three credentials to track.** Self-hosted Managed Agents gives each kind of caller its own:

1. The server API key covers requests sent to your server.
2. The inference credential covers the model calls that the server makes to the inference provider.
3. The environment key is for workers, the programs that poll the server for work and run the agent's shell and file tools in your sandboxes.

A Claude API key can still appear after the move, in a different position. It is one possible inference credential, and the server is the component that holds it.

**The software has to be requested.** The download is obtained by asking your Anthropic account team for access. A developer whose Claude Console organization was already given access signs in to the Claude Console at https://platform.claude.com and switches to that organization.

**Operations become your job.** You run and secure the server, its database, and the sandboxes, and you install every release yourself.